**Q: I've been shipping on Vercel for years, and my understanding is that the Vercel plugin for Claude Code only does deploys. Am I missing anything?**

You are missing two areas. According to its marketplace listing on claude.com, the Vercel plugin integrates Vercel's deployment platform into your development workflow and enables three kinds of work: production deployments, real-time log monitoring, and project configuration. All three can be done without leaving your coding environment. Deploying is therefore one part of the plugin, alongside watching logs as they arrive and configuring the project. Each area has a matching command in Claude Code: `/deploy` for production deployments, `/vercel-logs` for logs, and `/vercel-setup` for setting up the project.